The Plotly Cloud plugin, according to its listing in the Claude marketplace, lets Claude create, deploy, and manage interactive Dash data apps. Dash here means Plotly Dash, and the apps are deployed to Plotly Cloud. The listing says that all three activities happen "without leaving the chat," so the user stays in the conversation with Claude while an app is created, deployed, or managed.